Anyone may search the timetable through Noor's ferry connector, but viewing personal bookings needs a login. Submitting it to the Claude Connectors Directory, she fears she must either force everyone to sign in or drop the booking tools.

The Authentication step of the developer portal at claude.ai/directory/manage has a choice for this. In its **How users authenticate** section, **Authentication requirement** sets whether users must sign in, and **Authentication methods** sets how they do it. **Required when the server asks** fits an MCP server that starts without sign-in and has only some tools that need it, which describes Noor's.

She selects that requirement and then chooses the sign-in method. Directory connectors use OAuth 2.0 for authenticated services, such as tools that act on a user's account.